**Cowork sessions and `requireCoworkFullVmSandbox`**

Cowork is the part of Claude Desktop that handles longer agentic work. In a Cowork session on the local machine, Claude Code never fetches admin-console settings, even when the user signs in with a Team or Enterprise account. It does read policy deployed to the machine, unless the Claude Desktop configuration sets `requireCoworkFullVmSandbox`. In remote Cowork sessions, Claude Code receives neither admin-console settings nor policy deployed to the device.